**Q: An old note on our team wiki says the Claude tool runner can't cope with paused turns, so we wrap it ourselves. Still true?**

It's out of date if your SDK is recent enough. The tool runner (beta), the SDK helper that drives the tool-calling loop for you, resumes `pause_turn` by itself in Python from `anthropic` 1.1.0 and in TypeScript from `@anthropic-ai/sdk` 0.121.0. `pause_turn` is the stop reason you get when server-side tools such as web search reach the server's iteration limit.

Every automatic resume counts toward `max_iterations`, so pauses draw on the same allowance as the runner's other iterations. Your wiki note still describes earlier releases, where the runner ends on a paused turn and returns it as the final message without an error.